People who want Claude's help managing content stored in Adobe Experience Manager (AEM) can find a plugin for that purpose in the Claude marketplace. It appears under the name Adobe Experience Manager, at claude.com/marketplace/plugins/adobe-experience-manager, and its page offers the option to add it to Claude. Content management in AEM is the stated job of this plugin.